# Frequently asked questions: first sign-ins on a new Claude OAuth app

These answers cover Sign in with Claude, a beta service whose endpoints, parameters, and behavior can change. The OAuth app is the registration that you create in the Claude Console so that people can sign in to your product with their Claude account.

**I just created the app. Can I sign in already?**
Yes. Every new app begins in testing, a state in which sign-in is open to test users alone, and whoever created the app is on that list from the start.

**My colleague is in the same company. Why is she blocked?**
Colleagues get no automatic access during testing. Open the app's **Settings** tab, go to **Test users**, type the email address of her Claude account, and click **Add**. Finish with **Save changes**. The list holds up to 10 people.

**How can I tell that the integration works?**
Run the sign-in as a test user and look for two things. The approval page that Claude shows should carry your app's name, and the token response should include an `id_token`.

**The tool is for members of our Console organization only. Must Anthropic review it?**
No. Under **Who can link** on the **Settings** tab, select your Claude Console organization and save. The status changes to **Active** without a review, and people outside the organization can't sign in. Consider the future audience first: if you later open the app to others, members can lose sign-in until Anthropic gives its approval.